**A tool call in my Managed Agents session is waiting on approval. Who's supposed to respond, and with what?**

Your code responds. When the agent toolset in Claude Managed Agents uses the `auto` permission policy (available in the Go SDK from 1.72.0), a tool call can pause until the developer approves it. The answer, `allow` or `deny`, comes from the loop in your program that streams the session's events.

Which answer to give depends on whether anyone is watching the run. If nobody is, send `deny`. Do not write a handler that replies `allow` to every paused call, however convenient that looks for keeping a run moving.